**Is there a form I must submit to get out of the Claude API's Evaluation tier limits? And what are they for?**

The increase is automatic. The Evaluation tier is where new organizations, and those with limited usage history, may start on the Claude API. Its limits sit below the standard tier limits while account history is being established, and they rise on their own as your organization builds usage history.

As for purpose, these lower starting limits are part of how Anthropic prevents fraud and abuse. The condition for landing there is being new or having little history. Requesting higher limits exists as a separate route for organizations that need more, but the growth of the starting limits comes from usage.